A one-off cleanup is done at a company that makes a homework-feedback tool for music teachers. The engineer who did it has switched the `ant` CLI back to his everyday profile and doesn't plan to reuse that admin sign-in. Is the organization-wide credential gone?

No. Switching back, for example with `ant profile activate default`, changes which profile (stored sign-in) is active, but the `admin` profile keeps its credential on disk. To get rid of it, he logs that profile out by name:

```bash
ant auth logout --profile admin
```

The command revokes the profile's tokens on the server and deletes the credential. If he had signed in under another name, that name would replace `admin`. Someone who will need the credential for the next admin session can skip this step and leave it in place.